**We use message threads with Claude. A turn got refused, so I sent a continue request on the same thread with the credit token. Why won't it redeem?**

A continue request can't redeem a fallback credit token. In the fallback credit beta, a refusal inside a message thread returns a single-use token, and you redeem it with a request that either creates a thread or uses no thread at all. That retry must carry the whole conversation, together with the `system` and `tools` that were in effect. Because the token has only one use, be careful with failed attempts: something like a timeout can use up the token without telling you. Tokens from outside message threads differ, since they can be used repeatedly within their 5 minutes.